Compatibility with what an organization already has decides whether it can join this Claude Platform beta. Having HIPAA readiness on blocks access. Membership in the Cyber Verification Program is fine. For other Anthropic access programs the answer varies, as some can't be combined with it, so the company tells Anthropic support or its account team which ones its organizations use. These are the combination limits of Enterprise Frontier Safeguards (EFS).